**Q: I closed my terminal while a Claude Security scan was stopped. I assume I can open a fresh Claude Code session and run `/claude-security continue the scan` there?**

No, only the session that ran the scan can continue it. The Claude Security plugin's continue-scan recipe needs the `args` and the Run ID of the scan's last `Workflow` call. Both must be visible whole in the current conversation, either at the call or in the notice of its stop. If Claude cannot see both whole, the recipe tells it to say three things and stop: that it cannot see the scan here, that only the session that ran it can continue it, and that `claude --resume` reopens a closed session. So reopen the original session with `claude --resume`.